**Where MCP is working on long-running and streaming interactions**

A single request followed by a single response does not cover everything agentic workloads do. Some work takes minutes, some servers need to push, some results arrive as a stream, and a job may need steering while it is still running. In the Model Context Protocol (MCP), Core Maintainers Peter Alexander, Clare Liguori and Caitie McCaffrey are responsible for these needs. The roadmap of 2026-11-16, which is not a firm commitment, lists them first among its priority areas under the name Agentic Messaging Primitives.